Ingrid, an accounting manager, wants Claude to look through a folder on her laptop every weekday morning without being asked. She usually closes the laptop when she leaves for early meetings, and she wonders whether that matters.

The feature she needs is a scheduled task in Claude Cowork. She can create one in either of two ways: by asking Claude to set up a scheduled task, or by opening Scheduled in the sidebar. Her habit with the laptop does matter. For a scheduled task to use a folder on her computer, the computer has to stay on and awake with the Claude desktop app open so that Claude can access the folder. If her task checks the local Controls folder at 9am on weekdays, Ingrid leaves the machine awake and the app running at that hour.